Two receipts in one month on a Claude Team plan can be explained by usage credits, if the organization has turned them on. One receipt pays for the seats. The other covers credits that were added, whether an owner added them, auto-reload bought them automatically, or an owner purchased a usage bundle. On Team plans bought directly on the web, these purchases are billed apart from the subscription, and every one of them produces a usage credit receipt.